**Does "Anthropic managed" take Google out of login and invoicing?**

*If it's Anthropic managed, I figure Anthropic handles logins, permissions and invoices too, and Google is just in the name. Am I reading that right?*

No. With Claude Models on Google Cloud (Anthropic managed), the responsibilities are split. Anthropic operates the Claude API that serves your requests, while your Google Cloud project is the way you reach it. Three things come from the Google side:

- **Authentication:** you sign in with Google credentials.
- **Access control:** Google Cloud IAM (Identity and Access Management) decides who may use it.
- **Billing:** charges go through Google Cloud Marketplace.

"Anthropic managed" describes who runs the API. It also separates this product from Claude on Vertex AI, which Google operates.